**The reminder that keeps getting snoozed**

Jonas handles product operations at a media company. A calendar reminder tells him to compile customer feedback on Friday afternoons before roadmap review, and he misses it about half the time while comments keep piling up.

A scheduled task in Claude Cowork runs the job for him. Jonas can ask Claude to set one up or open Scheduled in the sidebar. A request looks like this:

```
Set up a scheduled task for every Friday at 4pm: run /synthesize-research against Product/voc-<current-quarter> plus the live Slack and Zendesk sources, and write the brief to that folder as voc-brief-<date>.md.
```

Here `/synthesize-research` is the Product Management plugin skill that he has customized. Every Friday at 4:00pm it runs against the quarter's Voice of Customer folder plus live Slack and Zendesk, and it writes a fresh one-page brief back to that folder.